**Three ways a tool's text can change in a Claude API conversation**

On the Claude API, a tool is a name, a description and a JSON Schema for its inputs, sent in the request's `tools` array. That array sits at the very front of the prompt prefix, so the method used to change a tool's text has consequences.

*Rewriting the entry in `tools[]`.* This route costs the most. The prompt cache restarts, and thinking blocks from earlier turns become invalid. A request that sends those blocks back gets a 400 on every account on Claude Opus 5.6, Claude Sonnet 5.6, Claude Fable 5.2 and Claude Mythos 5.2. Other models that run the same check may also reject it.

*Redefining the tool inline.* With beta header `inline-tools-2026-09-15`, the application appends a `{"role": "system", ...}` message holding a `tool_addition` block whose `tool` is `{"type": "tool_definition", "definition": {...}}`. From that message on, the new definition replaces the earlier one of the same name, while `tools[]` stays as first sent. This works on the Claude API, Claude Platform on AWS, Claude Models on Google Cloud (Anthropic managed) and Microsoft Foundry, on models that support mid-conversation tool changes, such as Claude Opus 5.6 but not Claude Sonnet 5. During the beta, the computer use and browser use tools can't be defined this way.

*Waiting for a new conversation.* Without that beta, no block can change a tool under its existing name. Each tool's text stays frozen for the conversation, and revised wording goes out when a new conversation starts.

Tool search solves a different problem. It serves discovery, where Claude finds what it needs in a large tool library on its own. Mid-conversation tool changes serve control, where the application decides that the tool set has changed and says so explicitly.